The Dragonboat plugin for Claude has four tools for connecting portfolio items with requests and integrations. Three of them begin with `link_` and one begins with `promote_`. Linking between a portfolio item and a request appears under two names, one for each direction. The marketplace listing shows the four tools as:

```
link_portfolio_item_to_integration
link_portfolio_item_to_request
link_request_to_portfolio_item
promote_request_to_portfolio_item
```